**Q: My `~/.ssh/config` has `ForwardAgent` and a couple of `LocalForward` lines for our dev box. Will Claude Desktop use them when it opens an SSH session there?**

Generally no. On its own connection to the remote machine, Claude Desktop leaves `ForwardAgent`, `ForwardX11`, `LocalForward`, `RemoteForward`, `DynamicForward`, `Tunnel`, and `GSSAPIDelegateCredentials` off, whatever your SSH config sets. Claude Desktop v4.16336.0 or later also keeps them off in the terminal and for commands that start with `!`.

There are exceptions. Some or all forwarding still follows your SSH config in cases that include a jump host (a machine that the connection passes through), a `ProxyCommand` that runs `ssh`, and, on macOS or Linux, a shared connection set up with `ControlMaster` and `ControlPath`.